The formulas and inputs in a market overview have been confirmed, and a compliance-minded team lead asks what remains before the numbers can be signed off.

Two parts of the checklist remain in the Calculation Verification Reference, a file in the pitch-deck skill of the Pitch Agent plugin in Anthropic's anthropics/financial-services repository. Output verification confirms that the recalculated result matches the figure stated in the original data, and a mismatch calls for investigating the difference in methodology. It also confirms that rounding is applied consistently and that results are plausible, with no order-of-magnitude errors.

Consensus verification applies where several estimates were combined into one figure. It confirms that all sources are included in range calculations, that the method for excluding outliers is documented, that midpoints use correct averaging, and that range bounds represent the actual minimum and maximum or a documented subset.